`metadata` in Update Session, the beta Claude Managed Agents endpoint on Amazon Bedrock (`POST /anthropic/v1/sessions/{session_id}`), is an optional map of changes to the session's metadata. Setting a key to a string adds it or replaces its value, and setting a key to null deletes it. Omitting the field keeps the metadata as it is. The whole field should not be set to null.

```json
{"metadata": {"foo": "bar", "draft": null}}
```

Here `foo` is added or replaced and `draft` is deleted.